A QA engineer has an MCP server (MCP is the open standard for connecting tools to Claude) that captures screenshots of a web page. He wants the pictures to come back in tool results, and his Python code currently joins every result item as if it were a string.

Version 2.23.0 of the Anthropic Python SDK, released on 2026-12-18, added images in MCP tool results. To use the feature, he sends this beta header in place of earlier MCP beta headers:

```
mcp-client-2026-11-21
```

His joining code needs a change too. In the beta types, the items of `mcp_tool_result` content became either text blocks or image blocks. Code that assumes text has to check each item's type, so he should treat an item as text only after confirming that it is a text block.